**`skills` entry, no `version`. Which skill version runs?**

The latest. When an agent managed by the Anthropic Terraform provider lists a skill in its `skills` argument and gives no `version`, it uses the skill's latest version. Each apply that changes a file of an `anthropic_skill` publishes a new version, shown in `latest_version_id`, so the agent picks up your file edits without any change to its own `skills` argument.

Don't carry this rule over to references that point at agents. An `anthropic_beta_deployment` that names an agent without `version` stays on its version when that agent gets a new one.